**Lab Notebook: Getting Session IDs Out of the Anthropic Terraform Provider**

*Aim: create a Claude Managed Agents environment and agent with the Anthropic Terraform provider (beta), and record the IDs that a session needs.*

**Entry 1.** I confirmed that our organization has access to Claude Managed Agents. The provider requires this for Managed Agents resources such as `anthropic_beta_environment` and `anthropic_beta_agent`.

**Entry 2.** My starting point was `examples/managed-agents/quickstart` in the `anthropics/terraform-provider-anthropic` repository on GitHub. My `main.tf` follows its layout: an environment called `sandbox` with limited networking, an agent called `assistant` with web search and web fetch disabled, and these outputs:

```hcl
output "agent_id" {
  value = anthropic_beta_agent.assistant.id
}

output "environment_id" {
  value = anthropic_beta_environment.sandbox.id
}
```

**Entry 3.** The provider block sets `organization_id = var.organization_id`. As a result, each plan verifies that my credentials belong to that organization and will not continue if they don't. I copied the UUID-shaped ID from the Organization settings page in the Claude Console. It is shown as zeros below.

**Entry 4.** I signed in and ran the deployment:

```bash
ant auth login
export TF_VAR_organization_id="00000000-0000-0000-0000-000000000000"

terraform init
terraform plan
terraform apply
```

The `init` step installed the provider from the Terraform Registry.

**Entry 5.** A second `terraform plan` reported `No changes`, which is the expected result after an apply. Had it listed changes that I never made, the next step would have been a bug report in the provider's GitHub issues.

**Result.** The `agent_id` and `environment_id` outputs hold the two values for starting a session.